**Two credentials for one host in a Slack channel (Claude Tag)**

A Slack channel can end up with two credentials for one host in Claude Tag, for example one from its own bundle and one from a workspace bundle. If the channel's credential covers a request, Claude uses it. If that credential is limited to certain paths or HTTP methods and the request falls outside them, Claude moves to the next credential that does cover it: the workspace's first, then one on **Slack**, the scope spanning every connected workspace. The rule at work is that the narrowest scope wins among credentials covering the request.